The opening question of `/claude-api hillclimb` asks what the hill-climb should optimize. A hill-climb is the cycle of running a fixed eval on a Claude-powered app, editing the app and re-running. This question precedes all others, even the one about which part of the app is open to change, since each goal makes the loop behave differently. Its options are drawn from what the eval really records: its metrics and its perf fields, meaning performance measurements such as cost or latency.